**Will an appended operator instruction be accepted?**

An application running a model with preserved thinking, such as Claude Opus 5.6 or Claude Haiku 5.5, keeps its top-level system prompt fixed and appends new instructions to the conversation. Whether the Claude request may carry them as `role: "system"` entries turns on the platform first, since only some platforms take them. Where the platform does, all models with preserved thinking qualify, while other models have to be checked individually. The feature is called mid-conversation system messages.